An app reconnects to a Claude Managed Agents session, sees that the status reads `idle`, and declares the turn complete. That conclusion may be wrong, because the status by itself doesn't show that the turn has ended. More than one idle event may exist in the history, and the latest one is the one that matters. The app should find that latest `session.status_idle` event and decide from its `stop_reason`, where a type of `requires_action` indicates that it should not treat the turn as finished.